A cluster operator supplies Claude Code's configuration to pods as read-only mounts and has a startup step that copies it into each session. He is about to update and wants a checklist.

His setup is the self-hosted runner on Kubernetes. Claude Code 2.1.339 (December 7, 2026) made a breaking change to how the runner reads config mounted read-only from a Kubernetes ConfigMap or Secret. Before updating, he should review that config's settings, rules, hooks and `env`.

Two more requirements came with the release for Kubernetes-mounted config. Hook scripts need this mode:

```
defaultMode: 0755
```

And a step that links or copies the config into sessions should add only the files that are absent. His startup step qualifies, so if it currently copies everything each time, he should change it to skip files that already exist.